# Service accounts and how they are archived

Among the Claude API's beta organization endpoints is a small resource called the service account, represented by the `BetaServiceAccount` object. A service account is a named non-human identity that belongs to the caller's organization. A deployment bot named `ci-deploy-bot` is a typical case.

The object is a pure identity: it consists of a name and an organization. Authorization lives on the things that reference the service account, which are federation rules used for workload identity federation (WIF). A rule points at a service account as its target.

To retire one of these identities, an administrator holding an OAuth access token with the `org:admin` scope calls the Archive Service Account endpoint:

```
POST /v1/organizations/service_accounts/{service_account_id}/archive
```

The only path parameter, `service_account_id`, is a string holding the ID of the service account to archive.

Two rules govern the operation.

The first concerns federation rules. As long as any live federation rule, meaning one that has not been archived, still targets the service account, the API refuses the request with HTTP 400. Archiving an issuer behaves the same way. An administrator has two ways to clear the block: archive those rules first, or change their target to another service account.

The second rule is idempotence. Sending the archive request for a service account that is already archived returns the service account, and its `archived_at` value is still the original timestamp. A repeated call therefore does not move the recorded time of archival.